A farming cooperative's developer needs a table that pairs each Slack channel ID with the ID that Claude Tag uses for it, and all she has is the workspace ID from Slack.

The Claude Tag API (beta, Claude Enterprise only) handles this in the Python SDK, using an Enterprise Admin API key with the `read:claude_tag` scope:

```python
client = anthropic.Anthropic()

channels = client.beta.organization.claude_tag.slack_channels.list(
    slack_workspace_id="T01ABCD2EFG"
)

for channel in channels:
    print(f"{channel.id}: {channel.slack.channel_id}")
```

As a query parameter, `slack_workspace_id` takes Slack's own workspace ID. The loop fetches more pages as needed. Each line shows the API's `slch_` ID from `channel.id` and Slack's ID from `channel.slack.channel_id`.

For a single row, she adds `slack_channel_id` with Slack's own channel ID. The request then looks up that one channel instead of paging: it ignores the cursor and any valid limit, and returns no cursor.